Synchronizing state in a Zoom App requires a room identifier that every participant agrees on, whether it names a Socket.io room, a Y.js document or a Redis key. The Zoom plugin's guide to Collaborate mode points to the meeting UUID for this job, since it is the same for all participants and unique per meeting instance. An app reads it through the Zoom Apps SDK method `getMeetingUUID()`:

```javascript
const { meetingUUID } = await zoomSdk.getMeetingUUID();
// Use as Socket.io room, Y.js document name, Redis key, etc.
```